While editing an older configuration for a downgrade, a developer of a newsroom scheduling tool finds a list of destinations for agent tokens. Adding the addresses of the company's token-issuing service seems like a way to keep calendar access working.

That edit would open a hole. The deployment is self-hosted Claude Managed Agents with workload authorization grants (WAG, in beta). A grant is a short-lived JSON Web Token that identifies an agent, and the server trades it at an authorization server for an OAuth access token. The list is `agent_identity.direct.audiences`.

During a rollback, each authorization server's issuer URL and token endpoint must stay out of the old release's `agent_identity.direct.audiences`. Otherwise, an MCP server could offer an agent token at that authorization server as a grant. The developer checks the list for both values, for every authorization server, and removes any that appear.